**Isn't `high` effort the same thing everywhere? Where should I begin when picking a level for Claude Opus 5.6?**

The name is shared, but the amount of thinking behind it is not. A given effort level doesn't mean the same amount of thinking on every Claude model, so results from your previous model don't settle the choice for Claude Opus 5.6. Effort is set in the Messages API with `output_config.effort` (`outputConfig.effort` in Java and PHP, `OutputConfig.Effort` in C# and Go). Begin at `medium`, then try several other levels on tasks from your own application. For each level, compare three things: quality, cost, and latency.